A single screenshot carries limited viewport information, so it says only so much about whether a design looks broken or cramped. Anthropic attaches that caveat to responsiveness, the last of four things a model can check in an image of an agent's output. The other three are layout (positioning and spacing), styling (colors, fonts, formatting) and content hierarchy (right order, proper emphasis). Together they are the example checks for visual feedback in "Building agents with the Claude Agent SDK," dated September 29, 2025.